Marek is writing a Windows desktop app in C++ for a language school, and he wants it to take part in the text conversation inside Zoom lessons. His first question is which object gives him access to that conversation.

The partner-built Zoom plugin in Anthropic's knowledge-work-plugins GitHub repository includes a Windows Meeting SDK chat example in C++ that begins with this step. Chat runs through an `IMeetingChatController`, which the app obtains by calling `GetMeetingChatController()` on its `IMeetingService`. The example stores the pointer in a global variable. If the pointer comes back null, it logs an error and returns, so nothing later in the setup touches a missing controller.

```cpp
IMeetingChatController* g_chatController = nullptr;

void initializeChat(IMeetingService* meetingService) {
    g_chatController = meetingService->GetMeetingChatController();
    if (!g_chatController) {
        std::cerr << "Failed to get chat controller" << std::endl;
        return;
    }
    // listener setup follows
}
```